**Why files vanish when a Vercel Sandbox stops**

Files in a session's working tree do not outlive the sandbox in the Vercel self-hosted sandbox quickstart from anthropics/claude-quickstarts. Because Vercel Sandbox offers no volume API, the directories the agent works in are ordinary ones with no persistent volume behind them. The quickstart's function makes two of them at sandbox start. One is `/mnt/session`; the other, used as the workdir in line with the other self-hosted sandbox variants, is `/workspace`.